Two file names separate the 64-bit and 32-bit lists of Microsoft Visual C++ runtime DLLs that ship with a Zoom Meeting SDK app on Windows. Starting from the x64 list, a developer drops `vcruntime140_1.dll` and adds `API-MS-Win-core-xstate-l2-1-0.dll`; every other entry stays the same. The result is the list that the partner-built Zoom plugin's deployment guide, in Anthropic's knowledge-work-plugins repository, gives for the x86 (32-bit) architecture.